Auto memory in the Claude Agent SDK lives at `~/.claude/projects/<project>/memory/` and is loaded into the system prompt at session start. The `settingSources` option (`setting_sources` in Python) has no effect on this load, so an empty array does not prevent it. There are two ways to disable auto memory: set `autoMemoryEnabled: false` in settings, or set `CLAUDE_CODE_DISABLE_AUTO_MEMORY=1` in `env`.